The Buying Agent, Anthropic's chat assistant for inbound buyers built on Claude Managed Agents (beta), raised the output of at least one sales rep, according to Carl Johnson's September 30, 2026 article. Johnson, an Anthropic sales development leader, wrote that inside sales rep Ojas had been able to 2.5x his output on closed won deals, meaning deals that ended in a sale, since the agent launched. The reason he gave was that the agent let Ojas focus on highly educated and ready customers who just needed help getting across the line.